`/usage` is a command in Claude Code, Anthropic's agentic coding tool for the terminal, and it gained new warnings in version 2.1.299. The changelog for that release names four subjects that the warnings cover. The first is max effort, the second is workflows, the third is always-on context, and the fourth is large tool results.